The `use-case-triage` skill in Anthropic's privacy-legal plugin (claude-for-legal GitHub repository) says that "Just a pilot" does not skip triage. A pilot that touches real user or employee data is subject to the same triggers as any other processing activity, and the skill tells Claude to apply the same classification to it. If a PIA, a Privacy Impact Assessment, is required, the pilot should have one.